# Side by side: one action, two tool shapes on the Claude API

Any action that a Claude API agent takes can reach your code in one of two shapes. It can be a shell command sent through a bash tool, or a call to a dedicated tool defined for that action alone. The code that receives the call is the harness.

| | Bash tool | Dedicated tool |
| --- | --- | --- |
| Range | Almost any action | One specific action |
| Input to the harness | An opaque command string, the same shape every time | Typed arguments |
| Main benefit | Broad programmatic leverage for Claude | An action-specific hook for the harness |

That hook supports four operations. The harness can **intercept** the call, **gate** it, **render** it, or **audit** it. Two comparisons show the difference in practice.

**Sending a message.** Through bash, the request may look like `bash -c "curl -X POST ..."`, which is hard to put behind a confirmation step. As `send_email`, the action announces itself by name, and the harness can wait for the user to approve it. The same reasoning covers other actions that are hard to reverse, including calls to external APIs and deletion of data. These are natural candidates for promotion because they require gating.

**Changing a file.** Suppose Claude reads a configuration file, and a colleague saves a change to it before Claude writes its own edit. Claude's view of the file is now stale. A dedicated `edit` tool can notice that the file differs from what Claude last read and reject the write. Bash has no way to enforce that invariant.

The choice therefore weighs breadth, which bash supplies, against control over a particular action, which a dedicated tool supplies.